It is Thursday afternoon, and the manager of a small bakery has to pay her staff through Gusto. She has Claude open and asks herself whether she can finish the job there rather than only look at numbers.

She may be able to, under one condition. The Gusto plugin in the Claude marketplace connects Claude to a Gusto account for querying and analyzing payroll and people data, and its listing adds: "Eligible customers can also run payroll in Claude." The plugin's tools include one named `run_payroll`. The word "eligible" matters here, because running payroll in Claude is limited to eligible customers and does not come automatically to everyone who connects an account. The bakery manager can pay her staff from Claude only if she is one of those eligible customers.